**Q: Can I write an exhaustive switch over `source` in `McpServerProvenance`? What are all the values?**

Include a default branch, because the set is open. In the TypeScript Agent SDK (v0.3.274 or later), `McpServerProvenance.source` says where an MCP server's definition came from. It is `sdk`, `plugin`, or a configuration scope: `user`, `project`, `local`, `dynamic`, `managed`, `enterprise`, `claudeai` or `agent`. The field is typed as a plain `string`. When you see a value you don't recognize, treat it as a configured source and never as `sdk`, which is reserved for in-process servers that your application registered.

```typescript
function origin(source: string): string {
  switch (source) {
    case "sdk": return "in-process";
    case "plugin": return "plugin";
    default: return "configured"; // includes unrecognized values
  }
}
```